An administrator at a publishing group has paired two Slack workspaces with Claude and wants one monthly ceiling on what Claude's channel work can cost. He had planned to track each workspace in a spreadsheet. The Claude Tag spend limit already covers this, because a single limit applies across every paired workspace.

To set it, he opens `claude.ai/admin-settings/usage/claude-tag` and enters an amount in the organization's billing currency. The limit resets at the start of each month, and he can change it at any time if the first figure proves too tight or too loose.

Not every organization sees that page. For example, an admin whose role can't view billing is redirected to personal usage settings, and the page is not available to organizations that bill through a reseller.